`computer_20250124` is one of the earlier types of the computer use tool, which lets Claude operate a desktop. For Claude Sonnet 5.5, Claude Fable 5.2 and Claude Mythos 5.2 it is unusable: no platform accepts it. This sets it apart from `computer_20251124`, a different earlier type that Amazon Bedrock still accepts for those three models. The current form, and the one to move to, is the computer toolset `computer_toolset_20260801`.